**How to create a Claude Code self-hosted environment from a script**

Self-hosted environments, in public beta on Team and Enterprise plans, can be created and deleted through the API so that every CI run gets a clean one. The runner that the CI job starts then registers into the fresh environment. These are the same endpoints behind the **Cloud environments** admin page on claude.ai, and they require the `anthropic-beta: ccr-byoc-2025-07-29` header.

Check three things first:

1. An Owner has turned on **Allow self-hosted environments** for the organization. Until then, the call returns a `403` `permission_error` reading `self-hosted runners are disabled by your organization's policy`.
2. curl is version 7.55 or later. Older versions treat `@-` as a literal header and send the request without authorization.
3. `$ADMIN_TOKEN` holds a current claude.ai OAuth access token for an account with an Owner role.

Then send the request:

```bash
create=$(curl -fsS -X POST -H @- \
  -H "anthropic-beta: ccr-byoc-2025-07-29" -H "anthropic-version: 2023-06-01" \
  -H "content-type: application/json" \
  -d '{"name":"ci-test-environment"}' \
  https://api.anthropic.com/v1/code/runners/self-hosted/pools \
  <<<"Authorization: Bearer $ADMIN_TOKEN")
ENVIRONMENT_ID=$(jq -er .pool.pool_id <<<"$create")
ENVIRONMENT_SECRET=$(jq -er .pool_secret <<<"$create")
```

With `-H @-`, curl reads the `Authorization` header from stdin, which keeps the token out of its argument list, the process list and the build log.

The response lands in the `create` variable without being echoed, and that matters. Its `pool_secret` field is a long-lived credential that can register runners into the environment. Store it as a masked CI secret, and print nothing but the environment ID from `.pool.pool_id`.